An Admin API key will not work for archiving a federation issuer (a registered external OIDC identity provider) on the Claude API. The credential has to be an OAuth access token scoped to `org:admin`, issued either through a workload identity federation rule or by `ant auth login --scope org:admin`. This requirement applies to the beta Archive Federation Issuer endpoint, `POST /v1/organizations/federation_issuers/{federation_issuer_id}/archive`, where the token is sent in the `Authorization: Bearer` header.